**Assuming an exiting pod is harmless**

A bakery chain's demand-forecasting agent runs on self-hosted Claude Managed Agents on Kubernetes. After a suspicious session, the on-call developer sees the sandbox pod listed as `Terminating` and starts writing "contained" in the team chat.

That status doesn't mean the code has stopped. While a sandbox pod shows `Terminating`, its code can keep running for up to 6 minutes on a node that is `Ready`. On a node that isn't `Ready`, there is no time limit.

Two tempting shortcuts fall short. A second `kubectl delete` doesn't always end the pod sooner, and `--force` only hides it. `/workspace` can go with the pod, so she first decides whether to copy the session's files. She then confirms from the pod's logs that it belongs to her session, and ends its processes:

```bash
kubectl -n cma exec cma-sandbox-x7k2p -c worker -- \
  /bin/sh -c 'kill -KILL -1'
```